STOP is one of four classifications in the use-case-triage skill of the privacy-legal plugin, part of Anthropic's claude-for-legal repository. The skill tells Claude to assign it when a proposed processing activity directly conflicts with the company's privacy policy. It rules out softening the result to "proceed with caution." The reason given is that the conflict has to be resolved, through either a policy update or a redesign of the activity, before the activity proceeds.